Claude Security, Anthropic's codebase scanning product running on Claude Mythos 5.1, focuses on high-severity vulnerabilities. These include memory corruption, injection flaws, authentication bypasses, and complex logic errors that pattern-matching tools typically miss. Anthropic says the product is particularly effective at finding context-dependent vulnerabilities, the kind that require understanding code across multiple files.